The plan-zoom-integration skill of the partner-built Zoom plugin, found in Anthropic's knowledge-work-plugins repository, follows a six-step workflow. First, Claude captures the target user flow and success criteria. Second, it chooses the correct Zoom surface and supporting services. Third, it defines auth requirements, scopes, and account assumptions. The fourth step breaks implementation into phases, and the fifth calls out hard risks early. The sixth step ends the plan with the smallest deliverable that proves the architecture.